A furniture retailer runs separate organizations for its stores and its online shop, under one parent. The finance engineer requests one cost report, split by the `cost_code` tag on projects, using the parent organization's key. The response is a `400` error.

This is how Claude Platform's Usage and Cost Analytics API treats project tags (reports by project and project tag are in beta, header `analytics-usage-cost-2026-08-24`). A parent organization's key reports across its child organizations, but each organization has its own tags. Any request with that key that groups or filters by project tag therefore fails. Both of these forms are affected:

```
group_by[]=tags.claude_project[cost_code]
tags[claude_project][cost_code][]=CC-4410
```

The fix is to run the tag report once per child organization, each time with that child's own Analytics API key. The retailer sends one request for the stores and another for the online shop.